**I'd like a table showing when each Claude-generated file was made, what kind of file it is, and how big. Can the Compliance API give me all three every time?**

It has fields for all three, but none is guaranteed. The Claude Compliance API's response from `GET /v1/compliance/apps/chats/generated-files/{claude_gen_file_id}` includes `created_at`, the file's creation timestamp in date-time format (for example `2019-12-27T18:11:19.117Z`); `mime_type`, the MIME type of the stored file; and `size_bytes`, a number giving the stored file's size in bytes. Each is filled in when available and can otherwise be null, so your table needs a way to display empty cells.